Every morning a ski resort wants an assistant to draft its snow report. The developer has the instructions written but can't work out the smallest request that gets a run going.

Claude Managed Agents, a beta feature that uses the `anthropic-beta: managed-agents-2026-04-01` header, splits this into steps. The agent comes first: CreateAgent (`client.beta.agents.create` in Python and TypeScript) holds `model`, `system`, `tools`, `mcp_servers` and `skills` as top-level fields. An environment, which is configured as `cloud` or `self_hosted`, also has to exist. Each morning's run is then a session, made with CreateSession (`client.beta.sessions.create`), which points at both by ID:

```json
{
  "agent": "agent_abc123",
  "environment_id": "env_abc123"
}
```

Those two fields, `agent` and `environment_id`, are the required ones. Leaving either out gives an incomplete CreateSession body, so the resort's job needs both IDs on hand before it starts.